Restraint is written into the instructions when a model is asked to vet one case of a Claude eval: it is told to be conservative and to raise a flag only when reasonably confident. It judges from three inputs, laid out like this:

```
PROMPT:
{prompt}

REFERENCE ANSWER:
{gold}

GRADER BEHAVIOUR:
{grader_description}
```

The last input describes how the grader decides pass or fail. The text that frames all of this starts with "You are auditing a single case from an evaluation suite" and is the per-case LLM auditor prompt.